**Two practices for a better brand skill draft**

"Add an example to match" and "ask it to flag uncertainty" are two practices that improve the draft of a brand skill, such as the reusable /on-brand command, in Claude Cowork. For the first, drop an example you like into the working folder that holds your brand docs, and Claude matches your structure and voice. For the second, add "flag anything you're not confident about" to the prompt, which shows you where to look first during review.